**Q: So if I generate 30-odd charts with the initiating-coverage skill, all of them actually land in the report, not just a best-of selection? That's how I read it.**

You read it correctly. In the initiating-coverage skill from anthropics/financial-services, Task 5 (Report Assembly) extracts the charts from the zip file produced by Task 4 (Chart Generation) and embeds all of them, 25-35 in total, at appropriate locations throughout the final DOCX report. The reason is visual density: the report requires one chart per 200-300 words. Every chart therefore has a purpose, either supporting a specific analytical section or contributing to visual storytelling and page density. Any optional charts you chose to create are embedded along with the 25 required ones.